A command-line tool that prints replies as raw text reads better with `(a*b)/c^2` than with math markup. To get that form, ask Claude for plain text only, rule out LaTeX, MathJax and notation like `\( \)`, `$` or `\frac{}{}`, and name the characters to use: "/" to divide, "*" to multiply and "^" for exponents. The instruction is needed because Claude's latest models otherwise default to LaTeX for expressions, equations and technical explanations.